**Q: Claude Tag published an artifact from one of our channels. I assumed it lives in Slack. Where is it stored, and for how long?**

It lives on claude.ai. Artifacts that Claude Tag publishes are pages hosted there, so anything that reaches one is held by Anthropic. That lasts until the channel's scope is removed or your organization's retention rules for shared artifacts delete it.

To remove a channel's scope, use `Remove this scope` in the ⋯ menu on the channel's page, if the menu lists it. This deletes more than the artifacts: the channel's transcripts, memory, and routines go too. Disconnecting the whole Slack workspace also deletes published artifacts, together with the rest of that workspace's Claude Tag data.